**Only `max_tokens` can leave that stand-in block at the end of a response, right?**

Three stop reasons can: `max_tokens`, `model_context_window_exceeded` and `stop_sequence`. On models that support progress updates (beta), such as Claude Mythos 5.2, a Claude API response that stops for one of these shortly after a tool call or tool result can end in an update. An update is normally a `thinking` block with a note before a tool call, but this one stands in for the unfinished work. Responses have no such block when Resumable Messages is turned on.

To continue, send the assistant message back unchanged, stand-in block included. Then add a `user` message that holds a `tool_result` for each `tool_use` block in that assistant message.